On a factory floor, a Java application lets Claude change machine schedules. The shift lead wants some changes blocked before they happen, and the developer currently throws an exception from deep inside the scheduling code to achieve that.

The tool runner (beta) in the Claude API Java SDK yields each assistant message before any tool executes, which gives a cleaner place to refuse. The developer inspects the tool call in that message and takes over the turn with `runner.setNextParams(...)`. A take-over means sending the assistant message and a `tool_result` for every call yourself. In Java it does stop the tool function from running.

The number of turns should be limited. This behavior doesn't carry over to every language: Python and C# still run the function after a take-over, and Go has none. Where a person approves each change, a manual agentic loop is the recommended route.